One step belongs ahead of the first collection run: let the people who record statements about security controls in claude.ai know that you will gather data about them. The reason is persistence. Whatever you store lasts longer than their membership in the organization, and it is personal data, namely a user ID, an email address, an IP address and a user agent. The records in question are Security posture attestations as exposed by the Compliance API, through the Activity Feed and the results endpoint's `attested_by` field.